An API designer at a payments startup has a polished design document that everyone approved, yet he worries it will not hold up once someone writes code against it. Jess Yan, Claude Managed Agents product manager, makes this argument directly in "Product development in the agentic era": a spec that reads elegantly in a doc can fall apart the first time you try to build against it. Her answer is to build early. Using Claude Code, she sketches an agent against pre-production versions of the Managed Agents API specs and, within an afternoon, has a real prototype running end-to-end. She says Claude Code takes her from a basic "hello world" test to a functional agent in the same sitting.